Building a list of contractors who may need a 1099 can take a single call when a US organisation uses Xero, because Xero has already worked out the payees, the yearly total for each and whether each contact has a tax ID. The tax-season-organizer skill in Anthropic's small-business plugin relies on this in year-end mode: Claude takes that output as its candidates and moves straight on to checking W-9s. The tool it reads first for this is `get_1099_report_summary`.